**Q: Why does `claude --teleport` complain about "Remote Control session expired"? I've never set up Remote Control. Did I enable something by accident?**

Seeing the message doesn't mean you did. In Claude Code, `--teleport`, which moves work between a cloud session and your terminal, connects over the same Remote Control session infrastructure that cloud sessions use. Its authentication and session-expiry failures therefore come out in Remote Control wording, such as `Remote Control session expired` or `Access denied`.

The token behind that connection is short-lived and scoped to your account. Run `/login` locally to refresh your credentials and reconnect, and check that you're signed in to the account that owns the session.